An engineering lead at a large logistics firm is sizing a service that syncs Zoom data into the company's reporting system. The firm is on a Business+ account, and she needs real numbers for her capacity plan.

The Zoom Plugin, a partner-built Claude plugin in Anthropic's knowledge-work-plugins repository, carries a rate-limits reference with those numbers. For the main Zoom REST API on Business+, it gives a limit for each endpoint category: Light 80/sec, Medium 60/sec, Heavy 40/sec and Resource-Intensive 20/min. Heavy and Resource-Intensive requests also share a combined daily limit of 60,000.

Her plan should note that the Resource-Intensive figure is per minute, while the other three are per second. It should also treat 60,000 as a single pool: if the service spends 50,000 calls on Heavy endpoints such as List Devices, only 10,000 remain that day for Heavy and Resource-Intensive work together.